**We log decisions with Claude Cowork several times a week from a shared Decisions folder. What should we set up so the log format carries over from one session to the next?**

Create a project from that Decisions folder. For a team that logs decisions regularly with Claude Cowork, the project keeps the log format attached, so the layout of your entries travels with the work. The starting point is the same working folder you already gave Claude access to in the Claude desktop app, the one holding the running log (such as `decision-log.md`) along with any exported threads or email chains. Regular use is the condition that makes the project worthwhile.